**I jump between Claude Code, Cursor and VS Code all day, and I use ChatGPT on the side. Am I right that Mnemoverse's MCP Memory covers all four with a single key and no server of my own?**

Yes, according to Mnemoverse's listing in the Claude marketplace. The developer's wording is "one key across Claude Code, Cursor, VS Code & ChatGPT, no infra to run." The four products named there are the ones you use, and the listing says one key works across them. "No infra to run" means there is no infrastructure for you to operate, which fits Mnemoverse's description of MCP Memory as hosted persistent memory for AI agents. Both points are the developer's claims about its plugin.